**Q: I'm new to rollups in TRES Finance. After a bunch of small transactions get merged into one entry, where can I see which originals went into it? Can Claude pull that up for me?**

That detail is in the Rollup Breakdown report in the TRES dashboard. The tres-rollup-rules skill in the TRES Finance plugin for Claude Code runs its GraphQL through the TRES Finance MCP connector, and the breakdown of which raw transactions were aggregated is not available through that connector, so you need to open the dashboard. The originals are still there, because a rollup is non-destructive: the raw sub-transactions are always preserved and remain visible in the Rollup Breakdown report.